A studio lead at a small architecture firm keeps hearing that Claude can now sit in on video calls. She wants to know whether this is real, when it arrived, and whether her firm's subscription includes it.

The feature is Claude Meetings. Anthropic announced on November 12, 2026 that it was available in beta, rolling out on Claude Team and Enterprise plans. Those are the two account types the announcement lists, so her first step is to check which plan the firm has. The beta also carries exclusions: while it lasts, Claude Meetings isn't available to some organizations, including those with zero data retention (ZDR), a HIPAA-ready configuration, or customer-managed encryption keys (CMEK). Once the feature reaches an eligible organization, Claude joins Google Meet calls and writes the notes and action items.